**Q: Our reviews average about 4.0, and I honestly can't tell if that's fine. How would Anthropic's growth-pulse skill rate it?**

An average of 4.0 is yellow under the defaults. The growth-pulse skill, part of Anthropic's small-business plugin, looks at the average review score over the trailing 90 days in its customer sentiment view: green is 4.3 or higher, yellow is 3.8 to 4.3, and red is below 3.8. The direction of the score is rated separately. That review score trend is green when flat or improving, yellow when down up to 0.3, and red when down more than 0.3. The skill's thresholds file says these small-business defaults should be tuned to the owner's actual targets.